**Every external site is blocked in the Code tab's Browser pane, but localhost loads**

In the Code tab of Claude Desktop, a Browser pane can refuse all external sites, even ones the organization allowlisted, while localhost dev servers and file previews go on working. HTML previews from SSH and WSL sessions open too, without running scripts. Administrators choose this behavior to keep both users and Claude away from external sites, and it also switches off the built-in browser in Cowork and chat. It comes from setting the managed setting `disableBrowserExternalNavigation` to `true`.